**What happens if I ignore the Agent Sandbox API migration and let GKE roll on to 1.37? Could I just do the move afterward?**

The cutoff is GKE 1.37.2-gke.1325000. That version and later ones remove the Agent Sandbox add-on's `v1alpha1` API, and without the move to `v1beta1`, no self-hosted Claude Managed Agents sandbox starts.

At that point the ordinary move is the wrong first step. If the cluster's stored versions or a sandbox chart install still show `v1alpha1` on 1.37.2-gke.1325000 or later, follow the procedure to recover the cluster, and don't start with the move. To avoid recovery altogether, hold automatic upgrades with a maintenance exclusion while you are on an earlier version and migrate before the exclusion ends.